**Q: Who makes the AI visibility audit plugin in the Claude marketplace, and has Anthropic confirmed who they are?**

The plugin is called "AEO Skills: AI Visibility Audit and Reports", and it is made by Atlan. AEO stands for answer engine optimization. Its listing in the Claude marketplace carries the Verified developer tier, which Anthropic gives to plugins from developers whose identity it has verified. That label is a statement about who the developer is. The marketplace files Atlan's plugin under three categories: Marketing, APIs and Websites. The listing has an "Add to Claude" button.